**Troubleshooting: Claude Fable 5.2's final report is hard to follow**

*Symptom.* After a long agentic task, the final report or handoff from Claude Fable 5.2 confuses its reader, or reads in a choppy way.

*Background.* Early testers placed Claude Fable 5.2's writing above that of Claude Fable 5.1 and found its clarity similar to Claude Opus 5.5's. Reports pose a separate challenge: the reader has usually seen neither the tool calls nor the files behind the work, so the report has to stand alone.

*Check first.* Look for old style rules in the system prompt. Because Claude Fable 5.2 follows such rules closely, a hard cap like "one instruction per sentence, in 20 words or fewer" can fragment its prose. Remove the rules that you no longer need before adding new text.

*Fix.* Add a system prompt section titled "Communicating clearly". Anthropic's suggested version opens this way:

```text
# Communicating clearly
Write for an intelligent but low-context reader. The person reading has not seen your tool calls, your reasoning or the files you opened, and may be switching in from other work.
```

The rest asks for self-contained messages, key points in the first few sentences, plain words, and no terms or abbreviations invented during the work. It requests mostly the style of ASD-STE100 Simplified Technical English: short sentences, one idea per sentence, active voice, and the same word for the same thing. Connected ideas go in prose, and bullets are kept for separate items.

*Expected result.* On agentic tasks, Anthropic saw less dense reports with fewer semicolons. Sentences also got shorter on workflow automation tasks. Adapt the text to your readers and product, and add instructions on length or required details if your use case calls for them.